**Four misconceptions about paying for Resumable Messages**

Resumable Messages, a beta feature of Claude Platform enabled with the header `resumption-2026-10-08`, continues a paused turn through further requests called resuming requests. These beliefs about its billing are wrong.

**"A turn is billed once, however many requests it takes."** Billing is per request. The API charges for each request of the turn that it serves, and a retry is charged like any other. The model's rates apply, and cloud platforms follow cloud platform pricing.

**"Resuming makes me pay output rates for the same text again."** No piece of output is counted toward `output_tokens` a second time. One situation does produce two sets of output charges: when one model refuses and another model starts the refused text again, you pay for what both models generated.

**"A refused resuming request costs nothing if it adds little."** Timing decides this. Once the API has begun to replay the incomplete block, meaning the block that was unfinished at the pause, a refusal leaves you paying for that request's input and for any new output. The rates are those for a refusal partway through the response, and they hold for every refusal category.

**"Automatic resumption in the SDK leaves nothing to configure."** When the SDK resumes turns for you, each resuming request that the API serves is still billed. The SDK has a limit on resuming requests, and setting that limit is how you control spend on this path.